An IT administrator, Fatima, set `DISABLE_AUTOUPDATER=1` on the engineering laptops. Now developers report that their Claude Code plugins have gone stale, and that the switch they once used to keep a plugin catalog current has vanished from the `/plugin` panel.

Both symptoms come from that variable. Any one of `DISABLE_UPDATES=1`, `DISABLE_AUTOUPDATER=1`, or `CLAUDE_CODE_DISABLE_NONESSENTIAL_TRAFFIC=1` turns Claude Code's plugin auto-update off for every marketplace (a catalog of plugins) and hides the auto-update toggle under `/plugin` **Marketplaces**.

The exception is `FORCE_AUTOUPDATE_PLUGINS=1`. To keep her variable and still let plugins update, Fatima sets both:

```
DISABLE_AUTOUPDATER=1
FORCE_AUTOUPDATE_PLUGINS=1
```

With both in the environment, the toggle is no longer hidden and auto-update is no longer switched off across the board. Whether a given marketplace updates then follows its `autoUpdate` value or its default.